**Q: Our deploys get signed off in an existing ticketing system. Can an agent built with the Claude Agent SDK hook into that, or am I limited to the allow/deny callback?**

You aren't limited to it. The `canUseTool` callback, which returns allow or deny for tool calls, and the `AskUserQuestion` tool for Claude's clarifying questions together cover most approval and clarification scenarios. To integrate an external approval system, use custom tools, which can connect the agent to existing ticketing, workflow or approval platforms. The same feature is how you implement domain-specific interactions tailored to your application, such as a code review interface or a deployment checklist, so your deploy sign-off and a pre-release checklist can both be custom tools.